**Q: We've been burned by bad AI citations before. I heard Quillit's citation accuracy jumped from the 60s into the high 80s and 90s after it moved to Claude 3.5 Sonnet. True?**

A: That matches what Quillit reported. Quillit, Civicom's qualitative research product, generates citations that refer back to transcripts and video recordings. In Anthropic's case study, Quillit Product Manager Jason Deniega said: "Before using Claude 3.5 Sonnet, our accuracy rating for citations was around 60-70%. After that, it was between 89-98%." He called this level of precision crucial for clients' confidence in the insights they receive. The case study attributes the 60-70% range to previous models.